# Lecture notes: absent, null and unknown values in a Claude Academy enrollment

An enrollment is the Admin API's record of one member in one Claude Academy course. A parser meets three kinds of missing information in it. Start from a record for a course in progress, with times in UTC:

```json
{"type": "academy_enrollment", "id": "acen_01JABCDEFGHXYZ",
 "actor": {"type": "user_actor", "user_id": "user_01J3K4L5M6N7P8",
           "email_address": "sam@example.com"},
 "course_id": "acco_tk9do23ky8ac", "course_title": "Claude Code 101",
 "status": {"type": "in_progress"},
 "created_at": "2026-10-03T16:20:00Z",
 "updated_at": "2026-10-04T09:12:30.500000Z",
 "badge_issued_at": null}
```

**Absent: the field depends on a type.** The `status` object above has no `completed_at`, because only a `completed` status carries it. In the same way, `actor.user_id` and `actor.email_address` are for `user_actor` only. The user ID matches the one returned by List members.

**Null: the field exists but has no value.** Above, `badge_issued_at` is `null` because the member doesn't have the course's badge. `course_title`, the English title, is `null` when the course isn't offered to your organization. `actor.email_address` is `null` when the member has no verified address. `status.completed_at` is `null` when the completion date isn't known.

**Unknown: the value is new to your code.** Anthropic can add actor types and statuses. An unrecognized status should be treated as not completed.

This Python function handles each case for a parsed enrollment:

```python
def summarize(e):
    actor, status = e["actor"], e["status"]
    user = actor["user_id"] if actor["type"] == "user_actor" else None
    done = status["type"] == "completed"
    when = status["completed_at"] if done else None
    return user, e["course_title"] or e["course_id"], done, when
```

Note that `done` comes from `status.type`, where `completed` is final. Testing the date instead would miss every completion whose date is `null`.